**Breaking up a large job for Claude**

*Question:* I've been building with Claude agents for a while, and my bigger jobs have lots of separate pieces. Does one agent have to grind through all of them in order?

*Answer:* No, a big task can be split across subagents, which are additional agents that each take a share of the job. The subagents work in parallel, so the pieces move forward at the same time and don't wait in a single line. Claude Academy teaches this technique in "Build with Claude," its collection on Claude Code, the Claude API, and agents. You can find it at academy.claude.com/collections/build-with-claude.